**Decision guide: sentence-by-sentence TTS or WebSocket TTS for Claude's voice?**

A voice assistant that streams Claude's reply to ElevenLabs text-to-speech (TTS) can hand over the text in two ways. The Claude Cookbook notebook "Low latency voice assistant with ElevenLabs" (Python, published November 24, 2025) covers both.

**Sentence by sentence.** The program waits for a full sentence and makes a separate TTS request for it. In the notebook's sample run, with `claude-haiku-5-5` at `effort: "low"` and the ElevenLabs model `eleven_turbo_v2_5`, the first audio chunk came 1.48 seconds after the Claude request began. The notebook rates this latency as excellent, but the speech sounds unnatural. Because the TTS model cannot see what follows, every sentence is voiced in isolation, and the prosody (rhythm, stress, intonation) breaks at each boundary.

**ElevenLabs WebSocket API.** This interface accepts streaming text. It keeps context from chunk to chunk, which gives natural prosody, and it sends back each piece of audio the moment that piece is ready. The notebook credits it with the lowest possible latency together with the best audio quality.

**Which to pick.** Choose the WebSocket API when both responsiveness and natural speech matter. The sentence pattern shows how to combine the two streams, but its quality problem comes from the method itself.

**Where to start.** Someone who wants a working conversation can begin with the Cookbook script `stream_voice_assistant_websocket.py`, described as production-ready. It records from the microphone until Enter is pressed, transcribes with ElevenLabs speech-to-text, streams Claude with conversation history, speaks through WebSocket-based TTS, plays audio without gaps through a custom queue, and loops continuously. Launch it with:

```
python stream_voice_assistant_websocket.py
```